A film festival's programming channel asks Claude to pull a screening schedule, and three people have each written network rules that might apply: the channel's owner, the workspace admin and central IT. Which rule decides?

In Claude Tag, those rules are domain entries (allow or block) stored in Bundles, which can also hold credentials. For environments that Anthropic hosts, Agent Proxy walks the Bundles from narrowest attachment to widest:

1. The Slack channel
2. That channel's workspace
3. Your Slack defaults
4. Wider attachments, such as your organization

The walk ends at the first level where a domain entry or a Bundle credential matches the request. If the channel owner's entry matches, that level decides. Read-only entries can carry a priority that the API doesn't show. The Claude Tag API is in beta and limited to Claude Enterprise organizations.